**Template-filling rules in the pptx skill**

Anthropic's pptx skill sets these rules for filling a PowerPoint template's XML. Delete an unused slot's entire group (image and text boxes), not just its text, then check for orphaned visuals in QA. Write one `<a:p>` per list item and copy the sibling `<a:pPr>` to preserve spacing. Put `b="1"` on the `<a:rPr>` of titles, section headers and inline labels such as `Status:` and `Owner:`. Let bullets inherit from the layout, overriding only with `<a:buChar>`, `<a:buAutoNum>` (numbered) or `<a:buNone>`, never a literal `•`. Text with leading or trailing spaces needs `xml:space="preserve"` on its `<a:t>`.